# How to Write a Smoke Test for a stdio MCP Server (TypeScript SDK v2)

The mcp-builder skill in Anthropic's anthropics/skills repository includes a Node/TypeScript guide for v2 of the MCP (Model Context Protocol) TypeScript SDK. It says to verify a server with a self-check script: a program that starts the built server, calls its tools the way a client would, and exits non-zero if anything fails.

1. **Import the client pieces.** `Client` comes from `@modelcontextprotocol/client`. `getDefaultEnvironment` and `StdioClientTransport` come from `@modelcontextprotocol/client/stdio`. Assertions use the strict form of `node:assert`.
2. **Create the client and connect.** Construct `new Client({ name, version })`, then connect it over a transport that launches `node dist/index.js`.
3. **Pass the server's variables.** `StdioClientTransport` hands the child process only a safe default environment, meaning `PATH`, `HOME` and similar. API keys and other settings have to be listed in `env`.

```typescript
import { strict as assert } from "node:assert";
import { Client } from "@modelcontextprotocol/client";
import { getDefaultEnvironment, StdioClientTransport } from "@modelcontextprotocol/client/stdio";

const client = new Client({ name: "smoke-test", version: "1.0.0" });
await client.connect(
  new StdioClientTransport({
    command: "node",
    args: ["dist/index.js"],
    env: { ...getDefaultEnvironment(), EXAMPLE_API_KEY: process.env.EXAMPLE_API_KEY ?? "" }
  })
);
```

4. **Assert on behavior.** The guide's example script compares the tool names returned by `client.listTools()` with an expected list, invokes tools with `client.callTool({ name, arguments })`, asserts that `isError` is not set on each result that should succeed, and inspects `structuredContent`.
5. **Close.** The last client call in the example is `client.close()`.
6. **Run it after every change**, together with `npm run build`, for instance as `npm run build && npm run smoke`.

The example's tool names, `example_get_user` and `example_search_users`, and its assertions are meant to be adapted to the server under test.